An older attorney tells his niece to "drill the multistate questions" as he once did. She has heard her exam may not include that section at all and wants to know who is right.

The `bar-prep-questions` skill in the law-student plugin of Anthropic's claude-for-legal GitHub repository includes a note on this terminology. According to the skill, the traditional UBE uses the MBE, the Multistate Bar Examination, for its multiple-choice portion. The NextGen Bar Exam replaces the MBE with its own integrated multiple-choice and short-answer question sets.

So the uncle's advice fits a traditional UBE candidate, while a NextGen candidate faces a different format. The skill has Claude ask for the exam format when it isn't in the student's profile and points students to the NCBE's jurisdiction page at <https://www.ncbex.org/> to confirm it.